Some work takes place outside your project and follows a schedule, and there the part to delegate in Claude Code is the trigger that starts each run. Two commands serve this: `/loop`, which re-runs a prompt on an interval on your computer and stops if you turn the computer off, and `/schedule`, which creates a routine in the cloud. Delba de Oliveira and Michael Segner name this pattern the time-based loop in "Loop engineering: Getting started with loops," dated June 30, 2026.